**Decision guide: where a tool permission belongs in Claude Code**

Claude Code can approve or block tools in a skill's `SKILL.md` frontmatter or in your permission settings. Choose by how far the rule must reach.

| Need | Use |
| :- | :- |
| Skip prompts when one skill is invoked | `allowed-tools` in that skill |
| Skip prompts for the whole session | Allow rules in permission settings |
| Block tools while one skill is active | `disallowed-tools` in that skill |
| Block tools for all skills and prompts | Deny rules in permission settings |

**Will the work continue over several of your messages?** An `allowed-tools` grant starts when you or Claude invoke the skill. In the main conversation, it is cleared by the message you send after the invoking turn ends. Longer approval calls for allow rules.

**Does the skill run in a forked subagent?** With `context: fork` in the frontmatter, `disallowed-tools` restricts the forked subagent's calls. In a skill without `context: fork`, it restricts the calls Claude makes after invocation, only for the remainder of that turn.

**Does the skill also declare `hooks`?** Where an organization's managed settings list `hooks` in `strictPluginOnlyCustomization`, a personal or project skill with `hooks` in its frontmatter loses its `allowed-tools` pre-approval, unless it is one of the exempt skills. If the hooks are dispensable, remove them from the frontmatter, since they don't run under that setting. If they matter, move the skill into a plugin and install it from a marketplace.